To make `claude --cloud` package up and upload the repository on your machine, Claude Code offers a switch that forces the bundle and upload. It depends on feature-flag fetching, so that fetching must be left on. The switch is the environment variable `CCR_FORCE_BUNDLE`, given the value `1` in your shell or under `env` in a `settings.json` file.